A reply from Claude may mix text with thinking or tool use blocks, and PHP code often wants just the text. The Anthropic PHP SDK pattern walks `$message->content` and checks each block before touching `->text`. In the version below, `break;` ends the loop once one text block has been printed, and removing it prints all of them. The check that makes both variants safe is `$block->type === 'text'`:

```php
foreach ($message->content as $block) {
    if ($block->type === 'text') {
        echo $block->text;
        break;
    }
}
```